When the GitHub Action of the Claude Security plugin for Claude Code needs a scan, the instructions for that scan come from a skill file. That file's frontmatter names Read, Glob and Grep under `allowed-tools` and carries the line `disable-model-invocation: true`. The skill is called ci-review, its description reads "The scan that the plugin's GitHub Action runs.", and it is stored in anthropics/claude-plugins-official at `plugins/claude-security/skills/ci-review/SKILL.md`.